Having a saved claude.ai login while a Claude Code session used a different credential carried a new consequence in version 2.1.326 (November 16, 2026). The credentials that triggered it were an API key, an auth token, a profile and workload identity. In that setup, Claude Code refused the messages that Claude tried to send to a session on another machine.